A raw HTTP request to the Claude API that authenticates with an OAuth token gets a 401 `authentication_error` when the token is placed in the wrong header. Putting it in `x-api-key:` is that mistake. Move the OAuth bearer token out of `x-api-key` and send it in the form `Authorization: Bearer <token>`.